Ten topics make up the standard questioning for any new matter in the litigation-legal plugin of Anthropic's claude-for-legal repository. They begin with identification and a conflicts check, continue through how the matter arrived (its source), risk triage, materiality, outside counsel and internal owners, and end with legal hold, key dates and initial posture. Working through this uniform list with in-house counsel is the task of the `/matter-intake` skill.